**Desktop usage split across three labels**

Rosa built an adoption dashboard for Claude Code, with one bar per place where people start sessions. Desktop use looks tiny, and there are extra bars with similar names that she can't place.

Those names are values of `app.entrypoint`, the attribute that Claude Code adds to its OpenTelemetry metrics and events when `OTEL_METRICS_INCLUDE_ENTRYPOINT=true` is set. The value `cli` marks interactive CLI sessions. The Claude Desktop Code tab is represented by three values that belong together: `claude-desktop`, `claude-desktop-3p` and `remote_desktop`.

Rosa changes her query so that those three values form a single Desktop group, while `cli` stays as its own bar. To compare active users between the two, she counts distinct `user.account_uuid` values in each on `claude_code.user_prompt` events.